# Who operates Claude Managed Agents on each cloud platform

Claude Managed Agents, in beta, is reachable through the Claude API and three cloud platforms. The operator of the service is not the same on all three, and two of them involve AWS, so the names deserve care.

| Platform | Service operator |
| --- | --- |
| Amazon Bedrock | AWS |
| Claude Platform on AWS | Anthropic |
| Claude Models on Google Cloud (Anthropic managed) | Anthropic |

**Amazon Bedrock.** AWS runs the service, and the agent's built-in tools execute in your own AWS account or on your own machine. AWS's documentation is the setup guide.

**The two Anthropic-operated platforms.** Here you choose between a cloud environment, where Anthropic runs the sandbox for tools and code, and a self-hosted sandbox, where a program of yours called a worker executes bash and file tool calls. Three differences weigh on that choice on both platforms:

- A self-hosted worker signs in with the platform's credentials in place of an environment key.
- Memory stores are usable only by sessions in a cloud environment. An agent that depends on them has to stay in one.
- MCP tunnels, which let Anthropic reach a private MCP server, are absent under either option. They exist only on the Claude API, where they are in research preview and need an access request.

**Google Cloud only.** On Claude Models on Google Cloud (Anthropic managed), self-hosting involves development work: you write your own worker, because running a prebuilt worker isn't an option there.